A research program manager at a biotech wants to know what a scientist should hand over after finishing a structured planning exercise. For the scientific-problem-selection skill in the Bio-Research plugin (anthropics/knowledge-work-plugins), Skill 8, Integration and Synthesis, names the output: a Complete Project Package of three documents. Document 1 is the Integrated Project Plan, 4-6 pages long, with references to the individual skill outputs, a timeline and milestones, and resource requirements. Document 2 is the Communication Materials: a 3-slide presentation, a 1-page summary, an elevator pitch script and talking points for different audiences. Document 3 is the Living Documents, the planning records kept in use during the project, such as the decision tree and risk assessment. The manager can check a submission against those three items.